**Q: For an experiment I want to see how `claude-opus-5-6` handles a task with our agent's setup but no system prompt. How would I write that against Claude Managed Agents in Python?**

Create the session with the `agent_with_overrides` form, which changes the configuration for that session alone:

```python
session = client.beta.sessions.create(
    agent={
        "type": "agent_with_overrides",
        "id": agent.id,
        "model": "claude-opus-5-6",
        "system": None,
    },
    environment_id=environment_id,
)
```

`model` swaps in `claude-opus-5-6`, and `"system": None` clears the system prompt. Fields you left out (`tools`, `mcp_servers`, `skills`) are inherited from the agent's latest version, because no `version` is given. The stored agent stays as it was. Note that a `model` override replaces the agent's whole `model` object, so its `effort` setting and any `inference_geo` pin don't carry over.